A vendor of financial-research tools serves a few large banks, and each bank will use its own storage bucket and its own encryption key. The vendor's platform engineer is about to provision a bucket in the vendor's cloud account anyway, assuming that every setup needs one.

When a company prepares to offer Enterprise Frontier Safeguards (EFS) on Claude Platform, it first chooses a path, meaning a decision about who holds the key and the bucket. Two setup steps depend on that decision: step 3, connecting the company's bucket, and step 4, creating the workspace that has EFS on. If all customers hold their own key and bucket, the company skips both. Since every bank here does, the vendor accepts the EFS terms and checks its access, then leaves out steps 3 and 4.